**Q: I approved a member's spend limit increase with an API call, and the response has `"type": "decision"` under `resolution`. I expected something like "api". What does "decision" mean?**

That value is expected. A request approved through the Claude API's beta Approve Spend Limit Increase Request endpoint comes back with:

```json
"resolution": {
  "type": "decision"
}
```

The `decision` variant means the request was resolved in some way other than automatic approval. It covers an approve or deny call to the API, an admin's action in claude.ai, and an action by Anthropic, so it is not specific to API calls. A separate variant exists for requests approved automatically under the organization's auto-approval setting, and `resolution` is `null` while a request is pending.